**I want a Sonnet agent that does all its own coding and only checks in with Opus for guidance. How do I build that with the Python SDK for Managed Agents?**

Enable `advisor` (a model the agent consults mid-turn) and switch the other two settings off explicitly. With the `multiagent_20261001` type in Claude Managed Agents (beta), `subagents` and `workflows` default to enabled. A block that sets only `advisor` therefore still lets the agent delegate to inline agents and start workflow runs.

```python
agent = client.beta.agents.create(
    name="Solo engineer",
    model="claude-sonnet-5",
    system="You implement backend features yourself. Consult the advisor before major design decisions.",
    multiagent={
        "type": "multiagent_20261001",
        "advisor": {"type": "enabled", "model": "claude-opus-5-6"},
        "subagents": {"type": "disabled"},
        "workflows": {"type": "disabled"},
    },
)
```

Drop the two `disabled` lines if you do want delegation and runs alongside the advisor. Amazon Bedrock offers neither this type nor advisor models.